**Questions and answers on Salesforce field names: Lead, Case, Task and Event**

The answers below come from the common-field lists in the salesforce-api skill's REST API reference, kept in Anthropic's claude-tag-plugins repository. An sObject is a Salesforce object type such as `Lead` or `Case`.

*Which fields can be expected on any sObject?* Every one has `Id` and `IsDeleted`, the creation pair `CreatedDate` and `CreatedById`, the modification pair `LastModifiedDate` and `LastModifiedById`, and `SystemModstamp`.

*Where does a lead record its conversion?* `Lead` has `IsConverted` together with `ConvertedAccountId`, `ConvertedContactId` and `ConvertedOpportunityId`. Its other common fields are `FirstName`, `LastName`, `Email`, `Company`, `Status`, `LeadSource`, `Rating` and `OwnerId`.

*Who assigns a case its number?* `CaseNumber` is auto-generated. A `Case` otherwise holds `Subject`, `Description`, `Status`, `Priority`, `Origin`, `Type` and `Reason`, the ID fields `AccountId`, `ContactId` and `OwnerId`, and two flags, `IsClosed` and `IsEscalated`.

*How do `WhoId` and `WhatId` differ on a task?* `WhoId` refers to a Lead or Contact, and `WhatId` refers to any object. A `Task` also has `Subject`, `Status`, `Priority`, `ActivityDate`, `OwnerId` and `Description`.

*Does an event use the same links?* `Event` lists `WhoId`, `WhatId` and `OwnerId` too. Its other common fields are `Subject`, `StartDateTime`, `EndDateTime` and `Location`.

*Which field names recur across these four objects?* `OwnerId` is listed on all four. `Status` is listed on `Lead`, `Case` and `Task`, and `Subject` on `Case`, `Task` and `Event`.